# Who writes the summary: client or server

A long conversation in the Claude tool runner can be shortened by summarizing it, a step called compaction. There are two places that summary can be produced. In client-side compaction, the SDK made an extra request of its own to get the summary. In server-side compaction, the Claude API summarizes the conversation internally. The TypeScript and Ruby SDK versions built for API version `2026-10-21` remove client-side compaction from the tool runner in favor of the server-side kind.

## A removal in two stages

The client-side option was unusable before it disappeared. In TypeScript SDK v0.129.0 it stopped working, and passing `compactionControl` threw an `AnthropicError`. In Ruby SDK v1.74.0 the same happened to `compaction_control:`, which raised an `ArgumentError`. The versions for `2026-10-21` delete the option entirely.

## What starts a compaction now

| Who decides | Mechanism |
|---|---|
| A token count | A `compact_20260112` edit in `context_management`, sent with the `compact-2026-01-12` beta |
| Your TypeScript code | `runner.compactBeforeNextTurn()` |
| Your Ruby code | `compact_before_next_turn` on the runner |

The token-count route has a floor: its trigger threshold must be at least 50,000 tokens. An application that knows when a phase of work has ended can use the runner method and pick the moment itself.

## Further settings

The threshold is not the only setting on server-side compaction. It also has the options `pause_after_compaction` and custom `instructions`.